**`stop_reason: "refusal"` on Claude Fable 5.2**

`stop_reason: "refusal"` is the value that the Claude API returns when Claude Fable 5.2 declines a request. The model runs safety classifiers, and these classifiers can turn a request down. A companion field, `stop_details.category`, names the refusal category, which tells the application what kind of concern caused the decline. An application that calls Claude Fable 5.2 can check `stop_reason` first and then read `stop_details.category` to learn more about the refusal.